When a request in a Claude conversation calls for running code or handling files, the chat moves to the cloud to do the work. Where chat and Cowork are combined, describing the job in any conversation is all it takes to begin a Claude Cowork task. Users whose message box still displays **Chat** and **Cowork** (the legacy interface) have to pick **Cowork** before they start, unless they are working in the Chrome side panel, where no such choice is needed.